Workspace spend limits, set in the Claude Console, let a team control how its pooled monthly API credit is used. On a Team plan, that credit for the Claude Platform lands as one balance in the linked Console organization, and every person holding an API key in that organization can spend from it. Setting workspace spend limits is the way to restrict usage by project or by teammate.